The `anthropic_federation_rules` data source of the Anthropic Terraform provider accepts three arguments, all optional. `include_archived` is a Boolean that adds archived resources to the results and defaults to false. `issuer_id` is a String that narrows the list to rules referencing that federation issuer. `max_items` is a Number setting the maximum number of items to fetch, and when it is unset or 0, all items are fetched.